The basic automatic PR review workflow for Claude Code Action, named "Claude Auto Review" in the solutions guide, runs without progress tracking. It listens for two `pull_request` event types:

```yaml
name: Claude Auto Review
on:
  pull_request:
    types: [opened, synchronize]
```

Here `synchronize` stands for new commits. The expected output is that Claude posts review comments directly to the pull request, adding inline annotations where appropriate.